**"Auto (match terminal)" theme and `/skills` sorting**

"Auto (match terminal)" is a theme option that Claude Code 2.1.111 added on April 16, 2026. Selected from `/theme`, it matched the terminal's dark or light mode. The `/skills` menu was updated in that release as well: it gained sorting by estimated token count, and pressing `t` toggled that sort. The counts used for ordering were estimates.